For a food truck's order-taking agent, a contractor is writing a test fixture: the exact message part to return when Claude's streamed ticket arguments turn out to be unreadable. The ticket tool has `eager_input_streaming` set to `true`, so the Claude API sends its input without validating it.

The full error reply is a `tool_result` content block:

```json
{
  "type": "tool_result",
  "tool_use_id": "toolu_01A09q90qw90lq917835lq9",
  "is_error": true,
  "content": "{\"INVALID_JSON\": \"<the unparseable input you received>\"}"
}
```

The fixture should assert that `content` is a string holding the serialized wrapper, which explains the escaped quotes, and not a nested object. It should also confirm that `is_error` is `true`. A JSON library should produce the wrapper so that the escaping is correct.

A second test covers the exception. When a strict tool call's block stays open, this reply is not sent, and the call is absent from the next request.